Claude for nonprofits, Anthropic's nonprofit pricing on the Team and Enterprise plans, does not require every team member to have the same email domain. A team can include people whose addresses end in different domains. Anthropic's guidance on allowed email domains gives more detail on the subject.